**Letting a Claude Code subagent remember corrections between conversations**

A review subagent is more useful if the preferences, corrections and project decisions it learns today are available in later conversations. Claude Code supports this with a persistent directory, enabled through the `memory` field in the subagent's frontmatter:

```yaml
memory: user
```

If the subagent starts with no memory instructions and no memory tool access despite this line, check whether auto memory is disabled. The feature is part of auto memory, so switching that off via `CLAUDE_CODE_DISABLE_AUTO_MEMORY` or the `autoMemoryEnabled` setting cancels the field's effect.